**`container=` in the Python SDK**

`container` is a top-level argument of `client.messages.create` in the Python SDK, set beside `model` and `messages`. In programmatic tool calling, where Claude's code calls your tools through code execution tool version `code_execution_20260120` or later, it carries the ID from the response that paused. The Claude API rejects a continuation that has pending programmatic tool calls and lacks this ID.

```python
response = client.messages.create(
    model="claude-opus-5-6",
    max_tokens=4096,
    container="container_xyz789",
    messages=messages,
    tools=tools,
)
```

Here `messages` holds the conversation history plus the tool result, and `tools` is the array from the original request.